A support engineer for an architecture firm's blueprint Q&A tool has a ticket about a document uploaded last week. She opens the Claude Console, sees an unrelated list of uploads, and has only one clue: a logged header value beginning with `wrkspc_`.

That value came from the `anthropic-workspace-id` response header, and it identifies the workspace in which the request ran. Files created through the Files API are scoped to a workspace, so she needs to view the right one.

First, she opens the Workspaces page at `platform.claude.com/settings/workspaces` and finds the ID in the **ID** column to learn the workspace's name. The default workspace is listed there too. Next, she goes to the Files page at `platform.claude.com/files` and selects that name in the workspace picker.

The same lookup leads to a request's other resources on Claude Platform, such as sessions, message batches, and skills.